Deciding on a Claude Enterprise member's ask for more usage calls for who asked (`actor`, a `user_actor`), when (`created_at`), and their live effective limit and period-to-date spend (`spend_summary`). Clients should expect that summary to be `null` when it couldn't be computed, and always once `status` moves from `pending` to `approved` or `denied`. Before that move, `resolved_at` and `resolved_by` are both `null`. The Claude Enterprise Admin API (public beta, Enterprise plans with usage credits enabled) returns these fields under an `slir_` ID with `type` `"spend_limit_increase_request"`, as the SpendLimitIncreaseRequest object.